**Combining a caller list and a sample argument on one Go tool**

A developer wants a single Claude API tool to fetch orders by id, take part in programmatic tool calling, and include `A-1001` as an example id. All three fit in one tool definition, provided code execution is listed with it. The caller list goes in `AllowedCallers`, the sample in `InputExamples`, and the pair of tools in a `[]anthropic.ToolUnionParam`:

```go
Tools: []anthropic.ToolUnionParam{
    {OfCodeExecutionTool20260120: &anthropic.CodeExecutionTool20260120Param{}},
    {OfTool: &anthropic.ToolParam{
        Name:        "lookup_order",
        Description: anthropic.String("Look up an order by id. Returns it as JSON."),
        InputSchema: anthropic.ToolInputSchemaParam{
            Properties: map[string]any{"order_id": map[string]any{"type": "string"}},
            Required:   []string{"order_id"},
        },
        AllowedCallers: []string{"code_execution_20260120"},
        InputExamples:  []map[string]any{{"order_id": "A-1001"}},
    }},
},
```